The Launch Radar template in anthropics/claude-for-legal is the Managed Agent cookbook for `POST /v1/agents`, and it has the same source as the `launch-watcher` Claude Code plugin agent. Its README describes it as a "cookbook, not a product" and states that it will not work out of the box. Before it works, the user has to point the MCP connectors at their launch tracker, load their risk calibration, set the cadence and configure where the memo goes.